**Q: My Zoom App dies with `SyntaxError: redeclaration of non-configurable global property`. All I wrote was `let zoomSdk`. Why?**

You're loading the Zoom Apps SDK from the CDN script, which already defines `window.zoomSdk`. Declaring `let zoomSdk` in your own code redeclares that global and causes the error. The zoom-apps-sdk skill in the partner-built Zoom plugin for Claude gives two fixes: use a different variable name, or use the NPM import.

```javascript
// CORRECT - use different variable name
let sdk = window.zoomSdk;

// ALSO CORRECT - NPM import (no conflict)
import zoomSdk from '@zoom/appssdk';
```

The conflict applies only to the CDN approach. The NPM import creates a module-scoped variable, so the name `zoomSdk` is safe there.